**Fetching a skill from the command line with an Anthropic API key**

With an API key in `$ANTHROPIC_API_KEY` and a skill ID in `$SKILL_ID`, one curl command fetches a skill directly from the Claude API. The key follows the word `Bearer` in the `Authorization` header, and a second header sets the version to `2026-10-21`.

```bash
curl https://api.anthropic.com/v1/skills/$SKILL_ID \
    -H 'anthropic-version: 2026-10-21' \
    -H "Authorization: Bearer $ANTHROPIC_API_KEY"
```

That command calls the beta Get Skill endpoint, `GET /v1/skills/{skill_id}`.